`/usr/bin/bash` was the only binary allowed to reach a host in a rule that Anthropic's claude-quickstarts openshell-policy project tested on NVIDIA OpenShell 0.1.2 (Linux x86-64, Docker Engine 29.9, supervisor logging `require_binary_identity:true`). The results were:

```
bash -c 'exec 3<>/dev/tcp/HOST/443'      allowed (bash itself)
bash -c 'curl …; true'                   allowed (child of bash)
bash -c 'sh -c "curl …; true"; true'     allowed (grandchild)
curl …                                   denied
sh -c 'curl …; true'                     denied
bash -c 'curl …'                         denied (bash replaced by curl)
bash -c 'exec curl …'                    denied (bash replaced by curl)
```

Curl was let through only when bash was among its ancestors.